A member of a Claude Team or Enterprise organization may look for Fable 5.2, Fable 5.1, or Fable 5 and not find it, even with a paid seat and up-to-date software. One possible cause is that the organization has not enabled that particular Claude Fable model. On these two plans, the decision about which models are available belongs to an owner.